# How to give users access to a private Claude Code plugin marketplace

Claude Code has no git token, and there is nowhere in the `marketplace.json` catalog to put one. Whenever someone adds, installs from or updates a marketplace, Claude Code calls `git` on that person's machine without interactive prompts and uses whatever credentials are already there. Granting access therefore means preparing each machine.

**1. Pick the protocol through the add command you send.**

```text
/plugin marketplace add git@host:path.git
/plugin marketplace add https://example.com/repo.git
/plugin marketplace add your-org/your-marketplace
```

The first form clones over SSH and the second over HTTPS. The third is GitHub `owner/repo` shorthand: Claude Code tries `ssh -T git@github.com` and uses SSH if that probe succeeds. Should the probe or the SSH clone fail, it usually clones over HTTPS.

**2. For SSH, tell users two things.** Their key has to be usable with no passphrase prompt, for instance by being loaded in `ssh-agent`. The host also needs an existing entry in `known_hosts`.

**3. For HTTPS, have users store a credential first.** The git credential helper stays enabled but may not prompt, and askpass programs such as one named in `GIT_ASKPASS` are not run. A credential the helper would have to request fails. GitHub users can store one with:

```bash
gh auth login
gh auth setup-git
```

**4. For GitHub Enterprise Server, confirm reachability.** Users need git access to that host from their machine. Send them the full URL, since `owner/repo` shorthand always refers to github.com.